## Why Claude calls a file-receiving MCP tool twice

Two calls with identical arguments, and file bytes landing in storage between them, are the normal pattern when Claude hands a file to a connector's tool. The first call only describes the file by name, type, size, and digest, so the MCP server can answer with a destination. Anthropic's servers deliver the bytes there, and the server does the tool's real work on the second call. This pattern is an upload, and the destination is an upload target. Both come from File Uploads and Downloads (`io.modelcontextprotocol/files`), an experimental extension that Claude uses with connectors added from the Connectors Directory.